"Per-user preferences and project context." is the kind of text that lets a Claude Managed Agents agent know what its persistent documents are about. You write it once, when creating the memory store (a beta feature), and the agent receives it as the store's `description`. Where to look is handled without your input: the platform puts a note about each mounted store directory into the system prompt automatically. Directory mounts don't apply on Amazon Bedrock, where the service runs memory tools for the agent.